When an AI assistant working in a Kiteworks instance needs the current user's details, or needs to check authentication status, a plugin from the Claude marketplace can supply both. The plugin is the Kiteworks MCP Server, which communicates over the Model Context Protocol (MCP), and its listing places this access under the feature heading User Information.